Refusing to execute a deploy until its check has actually passed is a task for application code. Consider an agent on `claude-sonnet-5-6` whose build check was answered with a running result, a `tool_result` with `status: "running"`. The check is still open, yet Claude goes on calling tools and can request the deploy, or a payment that awaits approval, ahead of time. Claude's interpretation of a tool result shouldn't serve as the safeguard. Handling tool output safely in this way is a design requirement of async tools on the Claude Messages API.